**Q: I don't want my whole conversation summarized. I only want to deal with Claude's reasoning from earlier turns. Is there something narrower than compaction?**

There is: context editing, which covers more specialized context management needs on the Claude API than server-side compaction does. Compaction (beta, for Claude 4.6 and later models and Claude Mythos Preview) summarizes earlier parts of the conversation. Context editing instead offers targeted strategies, and the one you want is thinking block clearing, which manages thinking blocks from earlier turns. It matters on models that keep previous thinking blocks, where they stay in context unless you clear them. On models that strip previous thinking blocks, the API drops them automatically. The other strategy, tool result clearing, handles old tool results in agentic workflows.